Running `ant auth login` launches your browser so that you can sign in to Claude Platform from Anthropic's `ant` CLI.

```bash
ant auth login
```

The first sign-in includes up to two selections. Organization comes first, and you choose one only when you are a member of more than one. Workspace selection follows. This sign-in is one of the ways to authenticate before using Claude Managed Agents (beta) on the Claude API.